**Q: We already tag documents with Purview labels. Is there a way to keep the Microsoft 365 connector away from anything carrying certain labels?**

There is. In Claude Desktop on 3P (third-party), add a `sensitivityLabels` array to the `managedMcpServers` entry whose `server` is `microsoft365`. The connector then blocks Outlook email, along with Word, Excel, PowerPoint, PDF and MP4 files in OneDrive and SharePoint, that carry any Purview label you list. Update all devices before you rely on it, because an older version of the app blocks only files, or nothing at all. Coverage has limits too: new files, new email, calendar events, Teams messages, site pages and meeting transcripts are among the things that are not checked.